**Advisor tool: purpose in brief**

Anthropic's advisor tool, currently in beta on Claude Platform, joins two Claude models in one task. The *executor* is the faster, lower-cost model that carries out the work. The *advisor* is a higher-intelligence model that the executor consults mid-generation. It reads the conversation and replies with a plan or a course correction, after which the executor continues. The design targets long-horizon agents such as coding agents, computer use and multistep research pipelines, where most turns are mechanical but an excellent plan is crucial.